**True or false: Claude Enterprise custom roles in the Admin API**

*1. A script with enough scopes can add a permission to a custom role.*
False. In a Claude Enterprise organization the custom-role endpoints only catalog roles and their permissions. Roles are defined in claude.ai organization settings or provisioned by Anthropic.

*2. The `display_name` field always equals the label shown in claude.ai.*
False. It is the field that holds a role's name, but the two can differ for an Anthropic-provisioned role, and Anthropic might rename such a role. A durable reference uses the `id`.

*3. A permission is a pairing of a `resource` and an `action`.*
True. Each `rbac_role_permission` has both. The resource may be every connector, one connector, a connector OAuth scope, a connector tool, or the organization's product features. A `connector_tool` resource, identified by `connector_id` and `tool_name`, can for instance carry the action `use`.

*4. A role with a single permission row must grant very little.*
False. One `organization` row with the action `capability_access_all` is a blanket grant of every product feature. It is never expanded into separate rows, so a tally has to count all that it describes.

*5. `capability_access_all_ga` includes features in research preview.*
False. That variant covers stable features only, which excludes anything labeled beta or research preview.

*6. `capability_access_all` leaves some things out.*
True. Neither blanket variant extends to model access or to the `permission_`-prefixed admin-panel permissions. `inference_hooks_inspection` is excluded as well, and a role holds it only through a row naming it.